A developer is building a command-line deployment tool. His draft login design opens a browser where the user logs in with a Claude account, while the tool asks his server every few seconds whether the login has finished and then collects the outcome.

That design is unsafe with Sign in with Claude, a beta feature of Claude Platform. When a desktop, mobile or CLI app waits for a sign-in's result, it must not get that result from the developer's back end, and polling is one example of doing so. The risk is that someone else could sign in as the app's user.

He should drop the polling loop before building further. The same rule covers any desktop or mobile version of the tool that waits for the result.